**Grouping Claude Tag spend by something other than user**

*We already report Claude Tag spend per person through the API. Can the same endpoint slice it by Slack channel or some other dimension?*

It can. Per-person reports use `claude_tag_user_id` in `group_by[]` on the Analytics API cost endpoint, `GET /v1/organizations/analytics/cost`, and that endpoint can also group Claude Tag spend by `slack_channel_id` and by `claude_tag_category`. For a channel breakdown, the parameter is:

```
group_by[]=slack_channel_id
```

The access conditions don't change with the grouping. The organization must be on a Claude Enterprise plan, the API key needs the `read:analytics` scope, and because the endpoint is in beta, every request sends the `anthropic-beta: analytics-usage-cost-2026-08-24` header.